Amara, a training coordinator, revises onboarding presentations with Claude a dozen times in an afternoon, and she was tired of approving every single save. She also wanted a weekly presentation produced on a schedule, with nobody there to click.

Claude Desktop v19.56994.1 (2026-12-22) changed slide decks and designs in third-party (3P) deployments, which is how her company runs the app. In Manual mode, a task asks at two points: before it makes a deck or design, and before it first saves it. It no longer asks at each later save, so her rounds of edits go through after those two approvals.

For the weekly presentation, she uses a scheduled task. Since that release, scheduled tasks can make and save slide decks and designs without asking.